During code review at a fishing-charter booking service, someone flags that the agent's spreadsheet entry says nothing about which release it should use. Is the configuration incomplete, and what will the agent get?

The entry is valid in Claude Managed Agents (beta):

```python
{"type": "anthropic", "skill_id": "xlsx"}
```

It sits in the agent's `skills` array and attaches Anthropic's pre-built Excel skill, a ready-made package of expertise for spreadsheet tasks. The `version` field is optional, and leaving it out means `latest`, so the agent uses the newest version of the Excel skill. Writing `"version": "latest"` explicitly has the same effect.

If the team would rather hold the skill steady, it can set `version` to a specific version, which pins the entry. Pinning is available for both kinds of attached skill: Anthropic's pre-built ones and the custom ones a team uploads to its workspace.